**Our incident runbook says "strip the IAM role" as the kill switch for a misbehaving Claude agent on Google Cloud. Good enough?**

No, that step leaves the agent running. For Claude Managed Agents on Claude Models on Google Cloud (Anthropic managed), the Claude API that Anthropic runs and you reach through your Google Cloud project, access is checked once, when a session or a deployment is created. Nothing checks it again while the work runs, so a session or scheduled deployment that the identity already started continues after you take its permissions away.

Replace the step with direct actions. For a running session, send a `user.interrupt` event with no `user.message` event after it, then wait for the `idle` status. For a scheduled deployment (a beta feature), pause, update or archive it.